Designing a database table is the task in front of a data analyst at a publishing house. Each row will describe one file that Claude made in a chat, and she must decide which columns to create and which of them may be empty.

The Claude Compliance API's generated-file metadata endpoint, `GET /v1/compliance/apps/chats/generated-files/{claude_gen_file_id}`, returns a `GeneratedFileRetrieveResponse` object with seven fields:

```
id: string
claude_chat_id: string or null
created_at: string or null
filename: string
md5: string or null
mime_type: string or null
size_bytes: number or null
```

Only `id` and `filename` are always strings, and `filename` is the file's display name. Those two columns can be marked as required. The remaining five, `claude_chat_id`, `created_at`, `md5`, `mime_type` and `size_bytes`, can be null, so her table has to accept empty values in each of them.